The example `calculator` tool in the Claude Cookbook "Tool evaluation" recipe (September 2025) requires Python-style `**` for exponentiation in its `expression` parameter. The caret `^` produced an error. In the sample report, agents on the mortgage and quadratic tasks (the recipe's loop is configured with `claude-sonnet-4-6`) tried `^` first and then retried with `**`. An expression from the standard deviation task shows the accepted form:

```python
(57.95918367346939)**0.5
```